The Text Editor Tool is a capability built into Claude that grants file system access and text editing, letting the model work with files and directories the way a software engineer would. The built-in part is limited to the JSON schema, which is the description of the tool and its inputs. Nothing touches the disk unless the developer supplies code that performs each operation Claude requests. Claude 4 and later models use version `text_editor_20250728`, while earlier Claude models use `text_editor_20250124`.